**The bash tool cycle in four steps**

A call to the bash tool (`bash_20250124`) on the Claude API is a single round trip between Claude and the developer's application:

1. Claude sends a `tool_use` block that contains the `command`.
2. The application executes it in its bash session.
3. The application puts the output, stdout and stderr together, in a `tool_result` block and returns it.
4. Claude either asks for a further command in the same session or responds with text.